**Q: I read about Warp's triage agent learning from maintainer comments and thought it was neat, but was that just a single demo, or did they use the idea more widely?**

It went well beyond one agent. As reported in the August 26, 2026 Claude Platform article "How Warp builds self-improving agents on Claude," Warp was running the same mechanism at scale across its open-source repo. Spec-writing agents, review agents and triage agents each carried their own self-improvement loop. The mechanism pairs a base skill, a file holding the agent's domain knowledge and instructions, with an improver skill that runs on a schedule, reads accumulated human feedback and proposes edits to the base skill.